**We run Claude Code sessions in a self-hosted environment. How can our internal API tell that a request really came from one of them, and who started it?**

Every session in a Claude Code self-hosted environment (public beta on Team and Enterprise plans) receives a JSON Web Token signed by Anthropic in the `CLAUDE_CODE_SESSION_ACCESS_TOKEN` environment variable. By verifying that token, your API confirms that the request came from a session in your environment and learns which user or service identity created the session.

One exception applies. A session behind a self-hosted Agent Proxy by default gets a token that works only through the proxy, which your services can't verify. If you need to verify session tokens, register the runner directly.